Claude's own frames write some errors to the developer console on the Claude page. A developer who is working out why an MCP App view opened without its embedded website can skip these errors and keep looking for the message that matches the real cause. One example of an error from Claude's frames that needs no action is:

```text
Unrecognized Content-Security-Policy directive 'webrtc'.
```